The account-only systems rules in Anthropic's Claude for Financial Advisors plugin apply to systems, such as custodians, that record accounts and owners rather than households. After Claude searches such a system by the household members' names, the rules tell it to show the advisor every account the search returned. An account whose owner's name doesn't match is shown as well. Each entry carries the owner's name, the masked account number, and the city and state the system gives.